Before rolling plugins out to a large insurance office, Beatriz needs to estimate how much traffic her file server will get from Claude Desktop on 3P.

For an unpinned plugin marketplace, a catalog not fixed to one version, each device asks a git server for the latest commit, or requests `marketplace.json`, at most once every 10 seconds per marketplace. After any change, each device clones the repository again, or downloads the archives that it needs for the plugins that it uses. Before Claude Desktop 19.39161.0, each device downloads every archive that `marketplace.json` lists.

Browsing adds traffic too. In Claude Desktop 20.10192.0 or later, when a user opens the page of a plugin that they haven't added, and its files are in an archive or another repository, the device fetches the marketplace again and downloads that plugin to show its contents. The plugin isn't installed, and the download is deleted afterward.